Rules summaries for two hundred titles are what a board-game café's developer wants Claude to draw on when staff explain a game. Before writing anything, she asks how much room each part of her instruction file gets.

She is building an Agent Skill, a folder of instructions that Claude loads when it becomes relevant, and its main file is `SKILL.md`. Three numbers apply:

- The frontmatter `name` holds at most 64 characters.
- The frontmatter `description` holds at most 1,024 characters.
- The body should stay under 500 lines for optimal performance.

The first two are validation rules, while the third is a recommendation. At startup only the name and description are pre-loaded, and Claude reads the body later, when every token competes with conversation history. Two hundred rule sets will not fit in that body, so she moves them into separate reference files.